**Explaining a higher bill for the same coding tasks**

If agentic coding sessions at `xhigh` or `max` effort cost more than expected after a switch from Claude Fable 5.1 to Claude Fable 5.2, check whether the model delegated a review of its own work. Anthropic saw Claude Fable 5.2 do so at higher effort levels in an agentic coding product, whereas Claude Fable 5.1 did not on those tasks. The reviewers it launches are subagents, and they can represent a large share of session cost.